A public AI diligence statement closes the first shareholder letter that Advantage Solutions ever issued. CEO Dave Peacock put it there to address the part Claude played in refining the letter. According to Anthropic's case study on the retail solutions provider, the letter is one instance of a broader change in the company's communications, which now involve Claude Cowork, Anthropic's tool that accesses local files and completes tasks autonomously.